Sending Claude Code's requests to a model other than Claude is not something Anthropic supports, no matter which gateway carries the traffic. A team comparing products to place in front of Claude Code should also know that Anthropic offers no endorsement of outside vendors' products, does no maintenance on them, and performs no audits of them. Both limits apply to the setup known as an LLM gateway, where a service run by the organization forwards Claude Code's model requests to the provider.